**I've written plenty of API clients, and I'm used to list calls having a default page size of 20 or so. What's the default when I list my organization's rate limits on the Claude API, and how big can a page get?**

This endpoint has no small default page to work around. When you call `GET /v1/organizations/rate_limits` (beta organization API) without the `limit` query parameter, all remaining matching entries arrive in one page and `next_page` is `null`. If you do want smaller pages, `limit` is optional and caps the number of items per page. Its minimum is `1` and its maximum is `1000`.